**Passing along what you know about a customer**

An engineer at a travel-booking startup knows a lot about some customers and almost nothing about others. He wants to describe each one to the Claude API without filling gaps with made-up values.

`POST /v1/user_profiles` takes an optional `external_user_details` object that holds details about the entity as the platform states them. All seven fields are optional: `account_status`, `country`, `email_hash`, `entity_type`, `name_hash`, `onboarded_at` and `reference_id`. He sends only what he has.

```json
{
  "external_user_details": {
    "country": "US",
    "reference_id": "cust_48213"
  }
}
```

He should check which beta header his code sends. The legacy `user-profiles-2026-03-24` and `user-profiles-2026-08-18` beta headers do not accept `external_user_details`. They take the top-level `external_id` instead, and `user-profiles-2026-08-18` also takes `external_user_onboarded_at`.